**Questions and Answers: Lex and the Writer's Experience**

**What is Lex?**
It is an AI-powered writing platform that uses Claude to assist professionals, academics and creative writers. Anthropic's case study lists it as a small entertainment-industry company in North America that uses the Claude Platform.

**Did users' feelings matter when Lex chose Claude?**
Yes. The decision rested partly on qualitative improvements in user experience. Founder and CEO Nathan Baschez said: "We focus on how the advice impacts users emotionally. It's like casting the right actor - Claude's 'voice' matched the brand and user experience we wanted to create."

**What did Lex's users report?**
The case study says they consistently reported increased confidence, greater productivity and more willingness to tackle challenging writing projects. It describes this as holding across a diverse user base of business professionals, academics and creative writers.

**Is speed the only benefit that Baschez claims for AI?**
No. He said, "AI can help you agonize less while writing, getting work done faster." He then added, "But it can also push you to think more deeply about your content."

**What did he expect from Claude in the long run?**
Baschez predicted that Claude will ultimately help create better writing for everyone. He named two ways it would do so: by facilitating fluid revisions and by offering diverse perspectives. This was his forecast, separate from the results that the case study reports.